At a travel magazine, the staff programmer has a bot that finds photos, but its replies are only lines of text. Editors want to see the picture itself, with a caption and the photographer's name.

Zoom's `unsplash-chatbot` sample, as shown in the Zoom plugin's Team Chat samples reference, displays an image by placing an item of `"type": "attachments"` in `content.body`:

```javascript
{
  "content": {
    "head": { "text": "Image Results" },
    "body": [
      {
        "type": "attachments",
        "img_url": imageData.urls.regular,
        "resource_url": imageData.links.html,
        "information": {
          "title": { "text": imageData.description },
          "description": { "text": `Photo by ${imageData.user.name}` }
        }
      }
    ]
  }
}
```

Here `img_url` takes `imageData.urls.regular` and `resource_url` takes `imageData.links.html`. The `information` object carries the image description in `title.text` and the "Photo by" credit in `description.text`. The message header, `content.head.text`, reads "Image Results".